Channel sharing is a factor in any access audit done with the Claude Tag API, which is in beta and available only to Claude Enterprise organizations. Once a Slack channel is shared with another workspace, the set of Claude Tag Bundles that apply in it changes. Bundles are named sets of access, such as connectors and repositories. An audit that matches Bundle targets (attachments to channels and workspaces) to channels by `slch_` and `slws_` ID should therefore also note which channels are shared.